**Packaging a skill for upload to your own server**

All the files of one skill belong under one top-level folder when you give that skill to an agent on a self-hosted Claude Managed Agents server. A skill called `my-skill`, for instance, has its `SKILL.md` at `my-skill/SKILL.md`. Uploading your own is the route to take, because the server lacks the prebuilt skills that the hosted guide's examples use. Skills supplied this way are called custom skills.